**Answering a thread from the project's chat**

The project's chat in a Cowork project is a place to answer a question that a thread asked in its reply. Claude passes your answer on to the thread. If Claude has nothing to add, a line below your answer shows which thread is at work on it. This requires an organization that deploys Claude Desktop with its own model provider and has turned on the project coordinator.